**Microsoft's first-time deployment SLA and the Claude Office add-in**

Microsoft's SLA for first-time deployment visibility is 24 hours, as cited by the debug command of Anthropic's claude-for-msft-365-install plugin. It covers the period between a fresh deployment of an add-in and the add-in becoming visible to users. For that reason the debug command treats a missing Claude Office add-in as normal when the deployment is fresh and less than 24 hours have passed.